Skill 8 (Integration and Synthesis), part of the scientific-problem-selection skill in the Bio-Research plugin, rests on one core principle: "Tell a compelling story with your choices." The reason it gives is that humans love stories. It asks that a research project have six story elements: a setting (background and problem framing), a problem statement, a new idea or approach, iteration, a conclusion covering what was learned and/or what is now possible, and passion, meaning authentic enthusiasm.